**Worked example: a missed label in Warp's issue triage agent**

Warp, which makes an AI-powered terminal on the Claude Platform, demonstrated its self-improving agents with GitHub issue triage. Two skills (files that encode knowledge for an agent) are involved: an inner skill that guides the task and an outer improver skill that refines it.

**The trigger.** Whenever someone files a new GitHub issue, a GitHub Action fires an agent. It analyzes the issue for complexity and feasibility, assigns labels and suggests a direction for the fix. Its inner skill file explains what each label means and how to research the codebase before acting.

**The miss.** On a sample issue, the inner skill did a solid job but omitted "ready to spec," the label signaling that a contributor can start building product and technical specs against the issue.

**The correction.** A Warp maintainer commented directly on the issue, stating what he expected and why he expected it. That made the feedback actionable and easy for the agent to absorb later.

**The improver run.** An improver is an observer agent that works on a schedule rather than per task, comparing agent suggestions with human responses and proposing a small, focused edit to the base skill. For triage it runs as a scheduled "update triage" agent in Oz, Warp's agent orchestration platform. In the demonstration the agent:

1. Authenticated to GitHub.
2. Ran a Python script bundled with the skill to pull recent issues carrying feedback.
3. Summarized them into a JSON file.
4. Read that file back into context.

Step 2 follows the Warp team's advice on progressive disclosure: keep a skill small and have it reference resource files and scripts. A bundled script also avoids writing fresh code on every run.